**An operator instruction is ready, but a tool call is pending**

Hold the instruction until the tool's output is in the conversation. Send Claude's turn back intact, empty-text thinking block included, then the result. On a Claude model with preserved thinking that accepts system messages, the instruction goes last as a system message:

```json
[
  {
    "role": "assistant",
    "content": [
      { "type": "thinking", "thinking": "", "signature": "..." },
      { "type": "tool_use", "id": "toolu_01", "name": "run_tests", "input": { "path": "tests/" } }
    ]
  },
  {
    "role": "user",
    "content": [{ "type": "tool_result", "tool_use_id": "toolu_01", "content": "2 failed, 48 passed" }]
  },
  { "role": "system", "content": "Plan mode is off. You can edit files." }
]
```

The `tool_use_id` of the `tool_result` equals the `id` of the `tool_use` block.